**I'm new to this and I rarely know a fund's full name. If I type something vague into the Franklin Templeton plugin for Claude, I assume it just picks the closest match and runs with it?**

No. The Claude marketplace listing for Franklin Templeton Funds and Insights describes a different behavior: when a fund name is ambiguous, the connector returns candidates. You then select the fund you meant, along with the share class, before continuing. So if the name you give could refer to more than one Franklin Templeton fund, expect to be shown the possible matches and to make the choice yourself. The listing covers both parts of that choice, the intended fund and the share class.